A podcast network's dual-stack server allows inbound HTTPS over IPv6 but has its IPv4 side firewalled off. The sysadmin assumes that is fine for a new service that will rule on employees' Claude requests.

It isn't fine for Inference hooks, the Claude Enterprise-only feature in which Anthropic calls your AI security server for allow or deny verdicts. The endpoint's host must have an IPv4 address, and Anthropic uses that address even when IPv6 addresses also exist for the host. The sysadmin therefore needs to open HTTPS on port 443 on the IPv4 side.

Two shortcuts are ruled out as well. A URL that names an IPv6 address as its host is refused, and so is a URL whose host is `localhost`. The endpoint belongs on a domain the network controls, at a publicly routable host with an IPv4 address.